With Bash sandboxing turned on in Claude Code, Claude's shell commands can still end up running with no write or network limits. One cause is a missing bubblewrap installation on Linux or WSL2, where the sandbox relies on that program. Running unsandboxed is Claude Code's default response whenever the sandbox fails its startup check. In v2.1.327 or later, `/status` reports the reason on a **Sandbox not running** line.